**Can I pull the text of a cloud environment's setup script from the compliance activity log?**

No. The Compliance API (`GET /v1/compliance/activities`) never records the init script, which Claude Code calls the setup script. For an Anthropic-hosted environment, the `anthropic_cloud` config offers two stand-ins.

`init_script_sha256` is the SHA-256 digest of the script's UTF-8 bytes, in lowercase hex. An auditor can hash the live script the same way and compare the result to match the event to that script. `init_script_size_bytes` gives the script's size in bytes.

When no script is set, the digest is that of the empty string and the size is 0. Both fields are optional and may be absent on activities recorded before they were introduced.